**Which Claude Code feature stays out of context until it is used?**

Context fills up during a Claude Code session, so it helps when material loads only at the moment it is needed. One feature works in two stages: a description is visible to Claude from session start, while the complete content waits until the feature is put to use. This on-demand loading is how skills behave. An unused skill contributes its description to the context window and nothing of its full content.